Bartholomew automates release notes with a script that calls Claude Code and pulls tickets from a hosted issue tracker. Mid-run, the tracker connection dropped and asked him to sign in again. There is no interactive panel to click in.

The tracker is a remote Model Context Protocol (MCP) server. When such a server needs a new sign-in and `claude mcp list` shows it, he signs in from his shell before retrying the connection:

```
claude mcp list
claude mcp login <name>
```

Here `<name>` stands for the server's name. The manual retry then depends on how Claude runs. For a non-interactive `claude -p` run, he starts the run again. A teammate who embeds the same workflow in an application built on the Agent SDK would instead reconnect the server from the Agent SDK code.